# Design Note: An Invite Detail Panel Built on the Claude API

**Goal.** An internal tool should display one organization invite when an administrator supplies its ID.

**Endpoint choice.** The Claude API offers Get Invite for this lookup. A call to `GET /v1/organizations/invites/{invite_id}` retrieves the single invite whose ID appears in the path. The endpoint is part of the beta organization section of the API reference, and the object it returns is named `BetaOrganizationInvite`.

**Summary area.** The top of the panel shows four fields that appear in the endpoint's example response. The `email` field is an address, `user@example.com` in the example. The `role` field is shown there as `"admin"` and the `status` field as `"pending"`. Because these are example values and not a full list of options, the panel prints whatever string arrives. The fourth field, `rbac_group_ids`, is an array of strings, so the panel renders it as a list.

**Timeline area.** Three timestamp fields go below the summary. Each is a string in the example response:

```json
{
  "invited_at": "2024-10-30T23:58:27.427722Z",
  "expires_at": "2024-11-20T23:58:27.427722Z",
  "accepted_at": "2019-12-27T18:11:19.117Z"
}
```

The samples differ in precision: `invited_at` and `expires_at` have six digits after the seconds, while `accepted_at` has three. The panel's date parser should accept both forms.

**Testing.** The example response can serve as a fixture for field names and shapes. Its `accepted_at` value is earlier than its `invited_at` value, so tests should not use this fixture to check the ordering of dates.